**What do I see during and after a load test in the MCP Inspector web client?**

If I start a run in the browser, am I stuck waiting blind until it finishes? And what comes out at the end?

You can watch it and cut it short. During the run, a progress line reports how many calls have been made and the latest p50 and p99 latency percentiles, and **Stop** ends the run early. Afterwards the summary appears as tables: an overview of counts and rates, then latency percentiles for the successful calls and for the failed ones. Tables for the warm-up, steps, stages and error messages appear when the run has them. The fields are identical to those that the command line reports.